**`gcloud kms keys create` for an EFS platform key**

`gcloud kms keys create` makes the optional key for Enterprise Frontier Safeguards (EFS, beta) on Google Cloud, inside a key ring that is created first:

```bash
gcloud kms keyrings create KEY_RING \
  --project=KEY_PROJECT_ID --location=LOCATION

gcloud kms keys create KEY \
  --project=KEY_PROJECT_ID --keyring=KEY_RING --location=LOCATION \
  --purpose=encryption --protection-level=hsm
```

Pick a `LOCATION` that fits your data residency rules. One key made this way can serve several EFS regions, where a region is a group of endpoints (`us`, `eu`, or `global`). The access grants to the EFS key service still have to be run once for every region served.